**Q: For ages I've steered Claude by writing the first few words of its reply myself as the final assistant message. Does that trick still work on newer models?**

That technique is called prefill, and it depends on the model. Prefilled responses on the last assistant turn are no longer supported starting with Claude 4.6 models and Claude Mythos Preview. If your Claude API integration ends the conversation with a partial assistant message for Claude to continue, you need to migrate it to an alternative before targeting those models. Audit your code for requests whose last turn is assistant text that you wrote, note what each prefill was meant to achieve, and rework those requests so that they no longer rely on it.